An auction house's lot-description agent was created on the Claude API with no approval settings at all. Its built-in tools and an in-house pricing function go straight through, yet every lookup on an outside provenance server stalls until someone responds.

That split comes from the default permission policies in Claude Managed Agents (beta). A permission policy governs whether a tool call may run, and the API default depends on the kind of tool. The agent toolset and custom tools start at `always_allow`, meaning no check. MCP toolsets, which hold the tools of a connected MCP server, start at `always_ask`, so each call waits for approval.

Amazon Bedrock uses other defaults. There, an agent toolset or MCP toolset sent without a permission policy gets `auto`, where the server allows, denies, or asks, or gets `always_ask` where `auto` isn't available.